**We have no eval suite at all. I assume we need to build one before the single-agent-loop skill is any use?**

You do not need an eval to start. If you have none, or none that tests the whole system, the single-agent-loop skill from Anthropic's single agent loop kit helps build one. It asks you for two things: a safe way to run your system on a test request, and some real requests. It then drafts about ten tasks and has you correct what done means for each of them. Only after your corrections does it run the tasks.